**Forked and blank-context subagents in Claude Code: a comparison**

A subagent is an agent that Claude Code spawns from a running conversation. One important way subagents differ is in what they know at the moment they start. A subagent that begins from a blank context has none of the discussion that came before it. A forked subagent begins with all of that discussion.

The forked kind is selected with this setting when the subagent is started:

```
subagent_type: "fork"
```

| | Blank-context start | Forked start |
|---|---|---|
| Earlier conversation | Not carried over | Inherited in full |
| What it knows at the outset | Nothing already discussed | Everything already covered |

A fork takes two things from the conversation that spawned it. The first is the full conversation. The second is that conversation's prompt cache, which comes along with the history. Forking is on by default in Claude Code, so it does not have to be enabled first.

What a subagent inherits is a separate matter from where it runs, and Claude Code has a default for that as well. In interactive sessions, spawned agents run in the background by default, which leaves the user free to keep working while they go. This default has two conditions: the session must be interactive, and the spawned agent must not be a teammate. Teammates are the one kind of agent spawn that the default leaves out.